# Troubleshooting: session files are missing on Kubernetes even though the agent was paused

**Symptom.** On a Kubernetes deployment of self-hosted Claude Managed Agents, you paused an agent, which interrupts its sessions and refuses new work. Files from a session are now gone. Work through these possible causes.

**The session had no volume.** Only a `/workspace` volume holds files apart from the sandbox. A pause ends the sandboxes of the agent's sessions, and a session without a volume loses its files with the sandbox.

**The session belonged to a coordinator.** A coordinator is an agent that uses the paused agent as a subagent. If you didn't pause the coordinator itself, its files weren't protected. The list of the agent's sessions omits these coordinator sessions. A session uses the agent as a subagent when it has the agent in `agent.multiagent`.

**The dispatcher never recorded the pause.** The count of days in `dispatcher.retentionDays` returns to zero only for a recorded pause. The dispatcher checks at 5-minute intervals, and it records nothing unless the setting is above `0` at the time. Without a record, the days don't restart, and a session past its idle limit can lose `/workspace` soon after the unpause.

**The release is older.** If you aren't on the latest release, find out whether `dispatcher.retentionDays` can delete files during the pause itself.

**Prevention.** An administrator can reset idle time directly. Send an update session request that contains no changes to every session that is idle or `paused`. When the agent is paused, hold the requests until its status is `paused`, and send them immediately before you unpause. For files that you must keep, also copy them with `tar` from the running pod or from a read-only mount of the volume.